Claude Code 2.1.350 and 2.1.351 are two consecutive releases of Anthropic's agentic coding tool for the terminal. In the changelog of the anthropics/claude-code repository, each has a single line: "Bug fixes and reliability improvements". Neither entry names a feature, setting, command or specific fix. They sit between two long entries, 2.1.349 and 2.1.352, which each list dozens of additions and changes.